**How do I get a first CLAUDE.md going for my team's repo without writing it from scratch?**

Let Claude draft it. Anthropic's AI-native SDLC playbook, written by Louis Claxton and dated August 21, 2026, advises running `/init` in the repo, which has Claude generate a starting CLAUDE.md from what it finds there. CLAUDE.md is the file of project context that Claude Code reads when a session starts. The generated draft then needs trimming, and the test is what a new joiner would need on their first day. Three kinds of content survive the cut: the commands for building, testing and linting, the conventions that matter, and the things Claude keeps getting wrong.